**I added the august connector thinking it only lets me chat with one simulated user at a time. Is that the limit?**

No, one-on-one conversation is only one of three ways to work with the twins. august builds digital twins of a company's users, which its listing describes as trained on the company's own data to respond as each person would. With the august connector, you can interview a twin one-on-one, run a full focus group, or send a survey to a whole segment of users. All three happen directly in Claude. A single interview reaches one twin, while a survey goes out to an entire segment.